Getting a tracker or report with a distinctive design depends on asking for it in specific terms. A prompt might rule out standard blues and grays in favor of a unique color scheme, or call for typography that feels modern and confident instead of generically corporate. Such requests matter because Claude in Claude.ai can otherwise fall back on its default fonts, colors and styles.